**No more `null` check for default-workspace traffic**

Code written for the legacy Usage and Cost API often treats a null workspace as meaning "default." For Claude Console organizations, the beta Usage and Cost Analytics API drops that convention and reports a real identifier prefixed `wrkspc_`. Default-workspace usage and cost can then be grouped and selected like any other workspace's: read the ID from a row's `workspace_id` field, or supply it in `workspace_ids[]`.